Two failures out of three parts pulled for a recheck do not mean that two parts are suspect. The count of defects found is almost never the count that should be treated as suspect, because the same cause may have reached other parts. Where that cause could have touched an entire run, every part in the run stays under suspicion until it is proven otherwise. The reference for `ncr-writeup`, the nonconformance-writing skill in Anthropic's Claude for Manufacturing plugin, takes this as its honest starting position.